Blanks such as `[phone number]` and `[Practice Name]` are placeholders that can show up in Claude's reply when the prompt omits facts the reply needs. A Claude Academy example for Claude Platform recorded both in a dental reminder whose prompt gave no practice name or phone number. If the app sends the reply without review, nobody fills them in and the user receives them as written. Putting the real name and number in the prompt gives Claude the facts it lacked.